**Fractional cents and zero readings in a member's current spend**

A value such as `"12050.5"` for a member's spend in the current period is normal in the Claude API: it counts minor units (cents for USD) with as many as three decimal places, since metered usage is not rounded to whole cents. A reading of `"0"` needs caution, because the API also returns it when the spend figure is temporarily unavailable. Both cases concern `period_to_date_spend`, part of the `spend_summary` effective-limit row on a spend limit increase request.